**I've always understood that a Claude subscription covers the apps and gives you nothing toward the API. Is that right? And if my developers do call the API, will it land on our subscription bill?**

That understanding is wrong for three plans. Claude Max, Ultra, and Team plans include monthly credits for the Claude API. As for your second question, Claude API usage is never charged to your Claude plan, so your developers' API calls won't show up as charges on the subscription. If your organization is on a Claude Team plan, the credits for all seats are pooled into a single monthly balance, which is capped at $500.